Lucía, a freelance data analyst, finished a project on a client's server, where she had run Claude Code through Claude Desktop's SSH sessions. She wants to end her Claude login herself, without asking an administrator, but can't tell where to look.

With a Claude account, Desktop can sign Claude Code in on the remote machine for up to 30 days, so the login may outlast her project. Each member can log out of their own sign-ins at claude.ai under **Settings > Account**. Claude Desktop's sign-ins appear there under the name **Claude desktop app**.

Lucía opens claude.ai, goes to **Settings > Account**, finds the entries named **Claude desktop app**, and logs out of them. This page covers a member's own sign-ins; ending someone else's is an action for the organization's **Members** page.